**Eval frameworks are optional for Claude applications**

An eval framework is dedicated tooling for organizing and running tests of model output, and an eval of a Claude-powered app does not require one. Input examples, a way to run the app on each, and a way to grade each output are enough. The runner is usually a plain Python script, though a CLI or a pytest suite works too. Restructuring the repository or rewriting inputs into a particular schema is equally unnecessary, because the existing codebase decides the eval's shape.